`inferenceFoundryAuthFlow` chooses how interactive Microsoft Entra ID sign-in for Azure AI Foundry runs in third-party (3P) deployments. Claude Desktop v1.19367.0 (2026-07-07) added it with two values. `device-code`, the default, shows a code to enter at `microsoft.com/devicelogin`. `browser` opens the system browser for an authorization-code (PKCE) sign-in.